**Reporting on headcount, attrition, diversity or org health**

When the request is a report on headcount, on attrition, on diversity or on the health of an organization, the Claude Cowork skill that fits is `/people-report`. It becomes available by adding the Human Resources plugin, which covers people operations work such as recruiting, onboarding and compensation analysis. Drafting a review for one engineer belongs to that plugin's other skill, `/performance-review`.